A Microsoft Entra administrator at an engineering firm uses Conditional Access device policies, and he wants the gateway sign-in from Claude's desktop app to satisfy them on the firm's Windows and Mac laptops.

Claude Desktop on 3P, the third-party deployment, offers `inferenceGatewayOidcAuthFlow` set to `broker`. The sign-in then uses Web Account Manager on Windows or Company Portal on macOS, and it can satisfy Conditional Access device and token-protection policies. It does not work on Linux.

The `broker` value needs Microsoft Entra ID. He sets the `issuer` in `inferenceGatewayOidc` to:

```
https://login.microsoftonline.com/{tenant-id}/v2.0
```

He also adds the redirect URIs for the Entra ID application registration. Both keys are deprecated, with `inferenceIdpAuthFlow` and `inferenceIdpOidc` as successors once every desktop in the fleet reads them; the originals keep working with no end date set.